**Full Python example, please: agent with one custom tool on `auto`.** First week with Claude Managed Agents, and I learn best from complete code.

This creates an agent on `claude-opus-5-6` with the Python SDK. The `permission_policy` key sits beside `input_schema` in the tool definition:

```python
agent = client.beta.agents.create(
    name="Support Agent",
    model="claude-opus-5-6",
    tools=[
        {
            "type": "custom",
            "name": "add_ticket_note",
            "description": "Add an internal note to one support ticket and return the note ID.",
            "input_schema": {
                "type": "object",
                "properties": {
                    "ticket_id": {"type": "string", "description": "The ticket ID"},
                    "note": {"type": "string", "description": "The text of the note"},
                },
                "required": ["ticket_id", "note"],
            },
            "permission_policy": {"type": "auto"},
        },
    ],
)
```

With `auto`, the server allows, denies or asks about each call, relying on the tool's name and description. Your application executes `add_ticket_note`, so check each call's `evaluated_permission` before running it, and use the latest SDK version. Managed Agents is in beta.